**Can I delete individual thinking blocks from history, say just the longest ones? Model is Claude Mythos 5.2.**

Only if what remains is one unbroken stretch. Mythos 5.2 has preserved thinking, and the Claude API check accepts any contiguous window of the original thinking blocks, with adjacent blocks in a turn counting as one. You may drop a run from the front, oldest first (after a compaction block, start with the oldest block after it). You may drop a run from the back, or from both ends.

Nothing else passes. With thinking in turns A, B, C and D, sending B and C is accepted. Sending A, C and D removes a middle block, which fails C and D. Reordering blocks fails in the same way.